**Self-hosted runner exit code for a superseded work order**

The self-hosted on-demand runner in Claude Code exits with code 1 when its work order was superseded, as of version 2.1.323. That release reverted an earlier change: versions 2.1.321 and 2.1.322 had changed the exit code for this case to 0. The revert concerns on-demand runners whose work order was superseded.